Long, multistep support conversations can demand deep reasoning, and a developer building a chatbot on the Claude API must also weigh what replies cost, how accurate they are and how quickly they arrive. Picking a model means trading among cost, accuracy and response time. The model to begin with for a balance of all three, and one that is suited even to the hardest of those conversations, is Claude Opus 5.6.